Some Claude API projects come through a cost review with nothing worth changing: every cost-cutting lever considered falls short of the ranking floor. Inventing a recommendation to justify the review is the wrong response. The `/claude-api cost-optimize` workflow treats this case as a success, and its changes deliverable then reads "no changes recommended", a phrase that can also stand as the report's next step.